The official MCP Registry is a service hosted at https://registry.modelcontextprotocol.io/. It is intended to be a centralized repository of Model Context Protocol (MCP) servers developed by community members, so that AI applications can reach those servers easily. The Registry is currently in preview, which means breaking changes or data resets may occur before general availability. Anyone who runs into a problem with it is asked to report the issue on GitHub at https://github.com/modelcontextprotocol/registry/issues.